**Using `ANTHROPIC_CUSTOM_HEADERS` to carry the API key**

`ANTHROPIC_CUSTOM_HEADERS`, which adds HTTP headers to requests from the latest `ant` CLI, can deliver the Claude API key to a proxy or gateway that requires it in `X-Api-Key`. Add the line, then unset the credential variables so the CLI doesn't also send its usual `Authorization` header:

```bash
export ANTHROPIC_CUSTOM_HEADERS="X-Api-Key: <key>"
unset ANTHROPIC_API_KEY ANTHROPIC_AUTH_TOKEN
```

With `--profile`, the line is ignored unless you pipe a key or token to the command. Exporting also passes the header to other programs in the terminal that read the variable. On Claude Models on Google Cloud (Anthropic managed), `ant` ignores the variable.